`SELF_HOSTED_AGENT_PROXY_BLOCK_DANGEROUS_CLOUD_CALLS`, the environment variable that sets best-effort cloud call blocks on Claude Code's self-hosted Agent Proxy, takes either `all` or a comma-separated list of types, such as `secrets,credentials`. The five types are `secrets`, `credentials`, `compute`, `storage`, and `read-only`. If the list has an unknown value, the proxy doesn't start. Use `all` where you can, because a call of one type can lead to access that another type blocks.